A user hands Claude a task on the Claude API, and before any work on it the application receives a request to view a directory. The `tool_use` block (the structure in which Claude asks for a tool call) contains these fields:

```json
"name": "memory",
"input": {"command": "view", "path": "/memories"}
```

Nobody had to ask for this lookup. Claude 4 and later models inspect their memory directory automatically ahead of a task whenever the memory tool is enabled.